# Worked example: routing an HTTPS ticketing server and its sign-in service

An engineer wants to expose one MCP server through a Claude Enterprise MCP tunnel on Docker Compose. The server answers at `https://tickets-mcp.example.corp:8443` and requires OAuth. Sign-in depends on an authorization server at `https://login.example.corp:443`, which is inside the company network. Both hosts have addresses in `10.4.20.0/24`.

**Is the server eligible?** Yes. Routes (name-to-URL entries) should lead only to MCP servers that require OAuth and, where sign-in needs it, to their authorization server.

**Does the authorization server get a route?** It does, because it is internal. It would also need one if its source-IP allowlist blocked Anthropic.

**What form do the URLs take?** Each is `scheme://host:port`, with nothing after the port, because paths are not allowed. Both use `https://`, so the proxy settings also need either `include_system_cas` or a mounted `ca_file`.

The relevant part of `config/mcp-proxy.yaml`, the proxy's file:

```yaml
routes:
  tickets: https://tickets-mcp.example.corp:8443
  login: https://login.example.corp:443
upstream:
  allowed_ips:
    - 10.4.20.0/24
```

The matching part of `config/tunnel-client.yaml`, the tunnel client's file:

```yaml
servers:
  - name: tickets
  - name: login
```

The engineer replaced the reference range `10.0.0.0/8` with a smaller one. `upstream.allowed_ips` is the protection against server-side request forgery, so it should hold the narrowest ranges that still cover the routed servers.

Both files live in the deployment directory. Once they exist, the engineer sets their mode from there:

```bash
chmod 644 config/*.yaml
```